# Why Prompt Caching Comes First in Claude API Agent Loops

An agent built on the Claude API resends its whole conversation on every turn: the system prompt, the tool definitions and each earlier exchange. A 40-turn task therefore sends its first turn 40 times, and task cost grows with roughly the square of the turn count. Prompt caching leaves the resending in place and bills the already-cached portion at the model's cache-read rate, a small fraction of the base input price. On every model and benchmark Anthropic measured, no other single lever saved as much, and at high hit rates agent-loop cost fell several-fold.

Caching can be automatic, enabled at the top level of the request, or explicit, with `cache_control` markers called breakpoints placed in the prompt. Automatic caching spreads its cost only across the turns of a single conversation. Explicit breakpoints are the right tool when many unrelated conversations begin with the same static prefix, or when layers of the prefix change at different rates. In a worked example in Anthropic's cookbook, a single explicit breakpoint on the static system prefix cut cost per task roughly in half over a queue of independent tasks. For agent loops the two methods combine well: one explicit breakpoint covers the static prefix, and top-level automatic caching covers the tail that grows each turn.

Whether the setup works is a question for the response's usage fields, since reading the code does not settle it. Once a loop has warmed up, `cache_read_input_tokens` should far outweigh ordinary `input_tokens`, and `cache_creation_input_tokens` should be about the size of one turn. A creation figure close to the length of the whole conversation is the warning sign. The check needs repeating whenever the prompt-assembly code changes.